Porting an old inventory system to a new framework is too big for one conversation, and the developer running an agent on Claude Opus 5.6 worries that it will lose its place partway through.

This is a long-horizon task, one that stretches over extended sessions. Claude's latest models, Claude Opus 5.6 among them, handle such work with strong state tracking. They stay oriented by making incremental progress, advancing steadily on a few things at a time without attempting the whole job at once.

The ability shows most clearly across multiple context windows or task iterations. Claude works on the task, saves the state, and carries on in a fresh context window. For the port, that means letting the agent convert a few modules, record where things stand in a file such as `progress.txt`, and resume in a new window told to review that file.